**I always assumed the Claude API was text in, text out. Do I have to convert my screenshots to text before Claude can work with them?**

That assumption is only half right. Output is text, but input can include images. Vision is the Claude Platform feature through which Claude reads and analyzes the images that you send to it, so a screenshot can be sent as an image.

All current models accept both text and image input: Claude Fable 5.2 (`claude-fable-5-2`), Claude Opus 5.6 (`claude-opus-5-6`), Claude Sonnet 5.6 (`claude-sonnet-5-6`) and Claude Haiku 5.5 (`claude-haiku-5-5`). You can therefore choose among them by capability and cost, and Claude's analysis of the image comes back as text.